One place where Claude can both read an athlete's training and act on it is what results when data from many apps is brought together. Zwift, Wahoo, TrainingPeaks, intervals.icu, Hevy, Withings, MyFitnessPal, Apple Health, Suunto, Polar, COROS, Oura, WHOOP and Garmin can all be connected, along with 30+ other apps, according to the Claude marketplace listing of the plugin that does this, athletedata.